**`benchmark.json` in skill-creator**

`benchmark.json` is the aggregate results file of the skill-creator plugin for Claude Code. It collects pass rate, time and tokens for the runs made with the skill and for the runs made without it. Having both sets of numbers together lets you compare the improvement in pass rate against the overhead that the skill adds in tokens and time.